**Found a key in an env file. Which workspace does it hit?**

*No label, no comments. Can a Claude API call itself tell me which workspace this credential belongs to?*

Send a request with it and read the `anthropic-workspace-id` response header. The value is the ID of the workspace that the request's API key or access token resolved to. It starts with `wrkspc_`, for example `wrkspc_01JwQvzr7rXLA5AGx3HKfFUJ`. The default workspace is reported this way too, under its own ID.

There are two situations in which the header won't appear:

- The credential doesn't resolve to a workspace, as on Admin API requests.
- The request fails before authentication completes, such as with a 401 error.

If your test returns a 401, you'll get no workspace ID from that response.